**Why deleting a folded subagent needs no rerun**

No additional eval run is required to delete a subagent and its prompt after a successful fold. The router lost its route to that subagent at the time the replacement skill and tools were wired into the main agent, which left the old code unreachable by any model. Deletion still waits for consent: the agent proposes keeping the fold, and the decision rests with the person. Anthropic's single-agent-loop-kit labels this outcome "Holds" in Step 3, "Fold a subagent into the main agent".